**MCP tasks on the Free plan and in scheduled recurring work**

MCP tasks are long jobs that a Model Context Protocol (MCP) server runs itself. Only some accounts get them in two places: new chats in the unified Claude experience on the Free plan, and recurring work that you schedule from a chat or from Cowork. No setting turns MCP tasks on for your account. If a tool that works only as a task fails in either place, run it from a Claude Code terminal session on a paid plan.